**The LSP tool in Claude Code 2.0.74**

The LSP tool, named for the Language Server Protocol, was added to Claude Code in version 2.0.74. It supplies code intelligence features such as go-to-definition, find references and hover documentation. Version 2.0.74 also extended the `/terminal-setup` command, adding support for four terminals: Kitty, Alacritty, Zed and Warp. Claude Code is Anthropic's agentic coding tool that runs in the terminal.